**forecast_scope.md (Clinical Trial Forecast skill)**

`forecast_scope.md` is a prompt file in the Clinical Trial Forecast skill, which lives in Anthropic's anthropics/life-sciences GitHub repository. It sets up a probability-of-technical-success forecast for one registered clinical trial by having Claude write a configuration file named `project.json`. The step takes the place of the project configuration that a person would otherwise write by hand. Everything that later steps need to know about the trial, the indication, the report and the model comes from what Claude writes at this point.